`IZoomVideoSDKChatMessage` represents a chat message in the Zoom Video SDK for Linux. It belongs to the Session & Messages group of the Linux API reference in the Zoom plugin for Claude, which has four other members. `ILiveTranscriptionLanguage` is a transcription language and `ILiveTranscriptionMessageInfo` is a transcription message. `IZoomVideoSDKSessionDialInNumberInfo` holds dial-in info, and `IZoomVideoSDKPhoneSupportCountryInfo` holds phone country info.